# SSH sessions refused when no AWS profile is named

Claude Desktop refuses SSH remote sessions on Amazon Bedrock when the AWS files' folder is `~/.aws` and the configuration names no profile, with one exception: a launcher that starts Claude Code on the host. Using a host's AWS profile (Claude Desktop 7.37095.0 or later, Linux or macOS host) therefore begins with naming it. Before the per-host, per-user setup of the profile itself, the administrator puts the profile's name in the `inferenceBedrockProfile` key.